**The failure described in absent-is-not-zero.md**

The `absent-is-not-zero.md` guidance in Anthropic's Claude for Manufacturing plugin describes a failure whose shape is always the same. A file did not land, a row did not match, a field came back empty, or an export stopped running three weeks ago. The skill then reads that hole as a fact about the plant when it is really a fact about the data. According to the guidance, the answer comes out clean, confident and wrong in the direction that hides the problem.